Eight days of margin is the minimum to add to the time allowed for responding to a case, a figure Anthropic supplies, when setting review-file retention for an Enterprise Frontier Safeguards (EFS) bucket. Objects named `review-…` expire whether or not their review is complete. The count starts at a write or replacement, and old versions remain noncurrent for that period again (3 days at most for summaries) unless every version is deleted. A smaller number also hits files already stored and their earlier versions. The CloudFormation parameter is `ReviewExpiryDays`: 1 to 9999, default "2555".